An organization's enforced settings hold values of different shapes: `true` for `content_redaction_enabled`, a list for `ip_allowlist_ip_ranges`, and an object like `{"chat": {"type": "fixed", "timescale": "day", "duration": 90}}` for `data_retention_periods`. A parser for the Compliance API's effective organization settings response picks the shape from the label beside each `name` and `value`:

```json
{
  "name": "ip_allowlist_ip_ranges",
  "type": "string_list",
  "value": ["10.0.0.0/8", "203.0.113.0/24"]
}
```

That label is the row's `type` field in the `settings` array, and its five values are `data_retention`, `provisioning_mode`, `string_list`, `integer` and `boolean`.